**Is there a way to work my Pylon support tickets from inside Claude?**

Yes. The Claude Marketplace on claude.com lists a Pylon integration, described in one line as "Search and manage Pylon support issues." Pylon is a customer support platform, and the integration gives access to that platform directly from Claude. According to the listing, you can use it to search customer issues, manage them, and resolve them. The Pylon page in the marketplace includes an "Add to Claude" button, and it names the tools that the integration provides, such as `search_issues` and `update_issue`.